**Viewing a Google file when no pane is available**

Using Claude on the web in a browser other than Chrome, or Claude Desktop with the built-in browser off, means a Google Doc, Sheet, or Slides deck can't be edited live in the pane next to the conversation. The file still appears as a card in the chat, and the option on that card to use in this situation is "Open in Google," which opens the file in the user's regular browser.